**Q: My Claude Code session in `bypassPermissions` mode is holding a message from another session until I approve it. When does that happen, and what becomes of held messages if I switch modes?**

When no `crossSessionInbound` value applies, Claude Code holds a `SendMessage` message from another session for your approval. This safeguard applies in `bypassPermissions` mode and also in interactive terminal plan-mode sessions where bypass permissions are available.

It has exceptions. Claude Code can deliver a message without asking when the sending session identifies itself as also bypassing permission prompts.

If you leave the permission mode while messages are held, Claude Code re-applies the inbound rules and delivers any held message that those rules now accept.